Getting a plugin you made into your Claude organization's library starts from your own plugins list, found at claude.ai/customize/plugins/yours. Open the plugin there and look at the top of its page. On Team and Enterprise plans, provided an Owner hasn't set **Publishing** to **Off**, the control that begins publication is labeled **Publish to org**.